A cloud security engineer is asked to sign off on running an autonomous app-building agent, adapted from Anthropic's Long-Horizon Coding Agent Demo, inside the AWS account that hosts the company's live services. She wants to know what to inspect first. The demo's README addresses her situation directly: anyone adapting the code should treat it as a starting point, "not a production-ready template." It names three areas to review against your own threat model before deploying to any account that holds real workloads or data:

- the IAM policies,
- the agent's command allowlist,
- the test-verification gates.

The warning carries extra weight because the repository, anthropics/riv2025-long-horizon-coding-agent-demo, was built for the AWS re:Invent 2025 demo, is archived, and will receive no security patches.